After you create a certificate authority (CA) for a Claude Enterprise MCP tunnel, it still has to be added in claude.ai, and the deployed tunnel stack's setup component won't do that for you. Under both forms of your own certificates ("your own CA" and "your own server certificate"), the step is done by a person, so plan to involve someone who holds the Owner or Primary Owner role.